**Fixing one ticket type keeps breaking another**

*This is driving me up the wall. I put our refund rules into the prompt I send Claude, refund replies got better, and now the answers to technical questions are worse. I tweak for technical and something else slips. Is my prompt just bad?*

That pattern is a recognized sign that a single request isn't enough for the job: a fix for one kind of input degrades another kind. When you find yourself repeatedly trading one fix for another, try a workflow, meaning several requests to Claude sent in an order your code controls.

A workflow lets each kind of ticket have its own prompt, so the refund rules can live in the refund prompt without affecting technical replies.